**Why does the claude-for-legal written-consent skill stop when it has no prior consent to copy? Surely a rough draft beats nothing.**

The skill, part of Anthropic's corporate-legal plugin, takes the opposite view. Its stop message says that a board consent drafted without the company's house format "will need more correction than it saves". The reasoning is that resolution language, recital depth, authorisation boilerplate and signature-block conventions all carry house-specific choices, which a reviewer would rewrite from scratch if the draft began from a generic template. The skill describes draft attempts without a precedent as "the highest-rework-to-value output this skill can produce" and says the hard stop is intentional. The stop applies only when there is neither a configured consents repository nor a seed consent.